When a recipe card or other design feels basic, the useful move is to pinpoint what is missing and request targeted improvements, repeating as needed. Generic output is something Claude can fall back on when given no guidance about the quality bar. Telling it to "approach this as an experienced designer would," pointing at a standard with "make this look like work from a top design agency," or having it score its own work against quality criteria all guide Claude toward a more distinctive result.